**What a Claude plugin can contain**

A Claude plugin, the package that brings a product or workflow into Claude, can bundle four kinds of pieces: an MCP connector, skills, an MCP App, and commands and agents. Any combination of them is allowed. No piece depends on the full set being present, so a plugin that ships only one of them, such as skills alone, counts as complete.